**Q: Which tool names does the ElevenLabs plugin for Claude expose for creating and managing agents? I want the exact identifiers.**

The Claude marketplace listing for the ElevenLabs plugin, which connects Claude to an ElevenLabs workspace for building ElevenAgents voice and chat agents, includes these tools for creating and managing agents:

```
agents_create
agents_delete
agents_create_branch
agents_create_draft
agents_delete_draft
agents_create_deployment
agents_create_test
agents_create_tool
```

Each of these names starts with the `agents_` prefix. Going by the names, two pairs match a create action with a delete action: `agents_create` with `agents_delete`, and `agents_create_draft` with `agents_delete_draft`. The other four are create actions for a branch, a deployment, a test and a tool.